**With a Server-to-Server OAuth token, I have to name the host in the URL when creating a Zoom meeting and can't put `me` there. True?**

True. The `build-zoom-rest-api-app` skill in the Zoom plugin of Anthropic's knowledge-work-plugins repository states that for Server-to-Server (S2S) OAuth the path must hold an explicit host user ID or email, and that `me` must not be used. A meeting is created through the Zoom REST API with a POST to the URL below, where `HOST_USER_ID` stands for that ID or email. The request sends the headers `Authorization: Bearer ACCESS_TOKEN` and `Content-Type: application/json`.

```
https://api.zoom.us/v2/users/HOST_USER_ID/meetings
```